After each Zoom board meeting, a housing cooperative's secretary needs a list of who came and for how long, and she asks what happens to members with no recorded departure. The meeting-events webhook example in the partner-built Zoom plugin (anthropics/knowledge-work-plugins) covers this in `processMeetingRecords`, its post-meeting step. From the stored `state`, it builds an attendance report with the meeting ID, topic, duration in minutes, total participants, and each participant's name, email, join time and leave time. A participant with no recorded leave time gets the meeting's end time. It then deletes the meeting's in-memory state.

```javascript
const attendanceReport = {
  meeting_id: meetingId,
  topic: state.topic,
  duration_minutes: state.duration,
  total_participants: state.participants.length,
  participants: state.participants.map(p => ({
    name: p.user_name,
    email: p.email,
    joined: p.join_time,
    left: p.leave_time || state.end_time
  }))
};

meetingState.delete(meetingId);
```